Core Maintainers and Lead Maintainers are the sponsors that every Model Context Protocol (MCP) working group or interest group needs. The requirement is at least two Core Maintainers, or alternatively one Lead Maintainer. The sponsorship covers both the group itself and its leadership, meaning the Leads of a working group or the Facilitators of an interest group.